So that an owner or their bookkeeper can audit any line of a payroll run, Anthropic's Small Business plugin provides a spreadsheet with two levels of detail. The main layout gives each person one row for each pay type, and a separate detail tab records every time-clock punch. In the payroll-prep skill's list of output formats, this file is the XLSX run sheet.